**Which request field lets me step in between turns?**

*I keep hearing that the Claude tool runner has "hooks", but I can't find a parameter for them in the API request. What am I missing?*

No such parameter exists, because the hooks are SDK helper features and not separate API parameters. The tool runner (beta) drives the loop of calling Claude and executing your tools, and on each iteration it yields the assistant message *before* the tools run. That is your chance to intervene. From the runner you can intercept errors, change a tool result, retry a turn with different parameters, stream, and compact, so many control needs are met without hand-writing the loop. Human-in-the-loop approval is the exception, and the manual loop is the recommended route for it.